`'customToolUseID'` is the camelCase array key that the Claude PHP SDK uses in a `user.custom_tool_result` event for Claude Managed Agents (beta namespace). Its value is `$event->id`, taken from the `agent.custom_tool_use` event that requested the tool, and it tells the session which call the result belongs to. Look at the request's `evaluated_permission` beforehand. An `ask` has to be confirmed before the tool runs, and a `deny` is neither run nor answered.

```php
// $event is the agent.custom_tool_use event
$client->beta->sessions->events->send(
    $session->id,
    events: [
        [
            'type' => 'user.custom_tool_result',
            'customToolUseID' => $event->id,
            'content' => [['type' => 'text', 'text' => 'All 42 tests passed.']],
        ],
    ],
);
```